# Questions and answers: who secures an MCP tool call?

These answers apply to tools in the Model Context Protocol (MCP), specification version 2026-07-28.

**What is a server obliged to do?**
Four duties are at the MUST level. A server that exposes tools has to validate all inputs, put proper access controls in place, rate limit invocations, and sanitize what its tools return.

**If the server sanitizes its output, can the client pass results straight to the model?**
The client SHOULD still validate tool results before they go to the LLM. When it checks inputs and outputs against the tool's `inputSchema` and `outputSchema`, it SHOULD respect the `$ref` resolution requirements of the specification.

**Why should a user see the arguments of a tool call?**
Displaying inputs before the server is called helps avoid malicious or accidental data exfiltration. Clients SHOULD do this, and they SHOULD also ask the user to confirm sensitive operations.

**Which side is asked to provide timeouts and audit logs?**
Both are client recommendations. Clients SHOULD implement timeouts for tool calls and SHOULD log tool usage for audit purposes.

**Does the protocol give special treatment to a state handle such as `basket_id`?**
It does not. A state handle is an identifier that one tool returns so that later calls can refer to stored state, and MCP has no concept of it. In the messages themselves, it is an ordinary string in a result and then an ordinary argument:

```json
{
  "name": "add_item",
  "arguments": { "basket_id": "bsk_a1b2c3", "sku": "..." }
}
```

The specification's advice on designing handles is non-normative. As a tool argument, `basket_id` is one of the inputs that the server must validate.